**Cutting startup time for scripted Claude Code calls**

By default, a non-interactive run started with `claude -p` behaves like an interactive session at launch. It discovers and loads your CLAUDE.md, auto memory, MCP servers, subagents, custom commands, skills, and hooks, drawing on both the working directory and `~/.claude`. To start faster by skipping that automatic discovery, switch on bare mode, which is done by adding the `--bare` flag to the command.